Thousands of menu descriptions pass through a food delivery platform each day, rewritten by Claude Opus 4.8. The budget is tight, and slightly less polished copy is acceptable. That profile fits `medium`, a level of the effort parameter intended for cost-sensitive use cases that reduce token usage while trading off some intelligence.

Later the same configuration gets reused for a much harder job: planning courier zones under many constraints. The plans look thin, as though the model stopped reasoning early. When a hard workload on Claude Opus 4.8 shows this under-thinking at `medium`, raising effort is the first lever to pull, so the zone planner moves to `high`. Prompting directly for more thought remains available if the developer needs finer control after that. The menu rewrites stay at `medium`, where the cost savings were the goal.